A construction site logbook collects four kinds of attachment: permit PDFs, foremen's plain-text notes, progress photos and datasets of material deliveries. Its developer has uploaded all of them to the Claude Files API and now needs a rule for placing each one in a Messages API request. The file's type decides which content block, meaning which typed item in a message's `content` list, carries the `file_id`.

| Attachment | MIME type | Content block |
| --- | --- | --- |
| Permit PDFs | `application/pdf` | `document` |
| Plain-text notes | `text/plain` | `document` |
| Progress photos | `image/jpeg`, `image/png`, `image/gif`, `image/webp` | `image` |
| Delivery datasets and other files | Varies | `container_upload` |

The `document` block serves text analysis and document processing, and the `image` block serves image analysis and visual tasks. The `container_upload` block sends a file to the code execution tool for data analysis and visualization. A reference works only on models that support the given file type.